**Q: I mostly follow currencies and commodities, and I assumed the MT Newswires plugin for Claude only covers stocks. Is that so?**

No. According to its Claude marketplace listing, the MT Newswires MCP server covers five areas: equities, fixed income, commodities, FX and macroeconomics. Equities (stocks) are only the first item on that list. FX means foreign exchange, so your currency interest is named explicitly, and commodities are named too.

On timing, the listing describes the financial news that the server delivers as "real-time, low-latency". Those are the listing's own words for the service that MT Newswires provides through the plugin.